Workload Identity Federation (WIF) uses three Anthropic-side concepts when it connects SPIFFE workloads to the Claude API: service accounts, federation issuers and federation rules. With SPIFFE in `discovery` mode, the trust domain's discovery URL is registered as the federation issuer, and a federation rule matches a workload's SPIFFE ID. Familiarity with all three concepts is a prerequisite, as is permission to create each of them in the Claude Console for your Anthropic organization.